**`screenshot` output and image size limits**

`screenshot` is a member tool of the Claude API's browser use toolset, `browser_toolset_20260801`, and your application answers it with an `image` block in a `tool_result`. The Claude API doesn't downscale images that come from a toolset. The executor, meaning the code in your application that runs Claude's browser calls, has to resize each capture before returning it. An `image` that exceeds the size limits of the model in the request makes the API respond with `invalid_request_error`, and Claude doesn't run.